# How to Put the Claude for Nonprofits Plugin to Work

Anthropic's Claude for Nonprofits plugin comes installed for every verified nonprofit. The sequence is context first, then the ready-made skills for marketing, hiring, fundraising, and donor relations.

**Step 1: Give Claude context and set ground rules.** Map where the organization's files and records live. Teach Claude how the organization writes. Tell staff what the organization's AI policy allows. Anthropic states that the organization's data isn't used to train its models by default.

**Step 2: Use the marketing skills for outreach.** These skills plan a campaign sized to the team that the nonprofit has and draft material in the organization's voice. They can also turn a report into a deck and give a second read before anything goes out.

**Step 3: Use the hiring skills when a role opens.** Have them write three documents: the job post, the interview guide, and the scoring rubric. After an offer is accepted, they can plan the new hire's onboarding. They also answer staff questions from the organization's own handbook.

**Step 4: Use the funding skills across a grant.** Begin by finding funders, then get a breakdown of a grant call and draft a proposal from the organization's own material. The skills continue into follow-through, which covers meeting prep, thank-yous, and reports.

Each of the later steps includes a task that depends on something particular to the organization: its voice in marketing, its handbook in hiring, and its own material in proposals.